Knowing in detail what they want, and being closely in sync with the codebase and with how the model behaves, leaves the best agentic coders with relatively few gaps between their prompts and the actual work. They still expect such gaps, or "unknowns," to be there. From this observation, one author concludes that shrinking unknowns and planning for them is, in many ways, what agentic coding skill consists of, and that people can get better at it by working with Claude. The argument comes from "A field guide to Claude Fable 5" (July 6, 2026).